**Polishing crossword clues with a round limit**

A puzzle app drafts crossword clues and has a second assistant judge them for fairness. The developer's hand-built loop either stops after one critique or bounces a clue back and forth endlessly.

In Claude Managed Agents (beta, header `managed-agents-2026-04-01`), an agent with dynamic workflows turned on writes a workflow, a program that runs other agents and combines their results. Inside a phase, which is a named stage of the run, that program can repeat work and choose its next step from what an agent returned. It can have a draft revised until a review passes or a set number of rounds is used up. The developer describes this to the agent: "Revise each clue until the fairness judge accepts it, stopping after four rounds." The feature is enabled with `workflows` in the agent's `multiagent` block.